**On-call runbook: escalating a failed request to Claude in Microsoft Foundry**

A request to Claude in Microsoft Foundry has to be traceable in two companies' systems, Azure's and Anthropic's. These steps collect what a support engineer needs before you open a ticket.

1. **Capture both identifiers.** Foundry puts request identifiers in the HTTP response headers for debugging and tracing. Copy the `request-id` value and the `apim-request-id` value, which belongs to Azure API Management. Put both in the ticket, because the pair lets the teams locate one request across Anthropic and Azure systems.

2. **Check the `model` value.** Foundry expects the name of a deployment, meaning a model instance created inside your Foundry resource. That name defaults to the model ID, such as `claude-sonnet-5-6`, but the person who created it in the Foundry portal may have chosen another, such as `my-claude-deployment`. Teams create custom-named deployments to manage separate configurations, versions, or rate limits. The request has to carry the deployment name, which is not necessarily the model ID.

3. **Confirm the authentication path.** For a service that uses Microsoft Entra ID, three things have to be true. Entra ID authentication is enabled for the Foundry resource, the service has obtained an access token from Entra ID, and the token travels in the `Authorization: Bearer {TOKEN}` header. Azure role-based access control (RBAC) manages access under this method, so also check that the caller has a role on the resource, such as **Foundry User** or **Cognitive Services User**.

4. **Read the response body as usual.** Responses from Claude in Microsoft Foundry follow the standard Claude API response format and include the `usage` object. The Foundry-specific information for tracing is in the headers from step 1.